Which models can answer instantly, without a reasoning step? An architect at a car-rental company needs the shortlist for a damage-report tagger that was built and tested that way, and she hasn't yet chosen where to host it.

Ten Claude models can turn off thinking through the Messages API, and the list is identical on the Claude API, Amazon Bedrock (bedrock-runtime), Claude Platform on AWS, Claude Models on Google Cloud (both Anthropic managed and Google managed) and Microsoft Foundry (hosted on Anthropic).

Seven are listed without an effort condition: Claude Opus 4.8, Opus 4.7, Opus 4.6, Opus 4.5, Sonnet 5, Sonnet 4.6 and Haiku 4.5. Three more allow it only at `high` effort or lower: Claude Opus 5 and Haiku 5.5, which take the `thinking.type` value `disabled`, and Claude Sonnet 5.5, which takes `between_tools`.

Amazon Bedrock and Microsoft Foundry (hosted on Azure) are separate entries with shorter lists.